**Q: Where exactly does an MCP client say what it supports?**

In Model Context Protocol (MCP) version `2026-07-28`, the client puts its capabilities in this location on every request:

```
_meta.io.modelcontextprotocol/clientCapabilities
```

Capabilities are the features a party declares it supports. For a client, elicitation handling (collecting input from the user when a server needs it) is a typical example. Because the field goes on each request, it isn't a one-time announcement.

The declarations are binding in both directions. Client and server must both respect the declared capabilities for the whole interaction: the server honors what the client declared, and the client honors what the server declared.